**Q: What do I get at the end of a reg-gap-analysis run?**

You get a remediation plan, saved as a dated markdown document for the file. The reg-gap-analysis skill, in the ai-governance-legal plugin of Anthropic's anthropics/claude-for-legal repository, sorts the plan into four groups: must-do, should-do, already compliant, and accepted gaps. The document therefore covers requirements the organization already meets and gaps it has accepted, alongside the outstanding work. The skill's description says that the plan comes with owners and deadlines. This full output is for a regulation that applies. When one doesn't, the skill's instruction is "one line and done."